**Picking a key scope for a bot that maintains project groups**

Imagine a bot that opens a Claude Enterprise group when a project starts, adjusts who is in it, and deletes it at the end. The Admin API supports all of that, provided the identity provider did not provision the group through SCIM. The bot cannot edit custom roles, which the API exposes for reading only and which are handled in claude.ai organization settings. For the group `POST` and `DELETE` calls, give its Enterprise Admin API key the `write:rbac_groups` scope.